# How to set up StockPilot, measure the baseline and deploy

StockPilot is the inventory agent used in Anthropic's Code with Claude 2026 workshop on agent decomposition, kept in the GitHub repository anthropics/cwc-workshops (not maintained).

## 1. Install and seed

```bash
git clone https://github.com/anthropics/cwc-workshops && cd cwc-workshops/agent-decomposition
uv sync
cp .env.example .env
uv run seed
```

Put your `ANTHROPIC_API_KEY` in the new `.env` file. The `seed` command generates simulated inventory data covering 250 SKUs.

## 2. Run the baseline

```bash
uv run evals --agent before
```

All 12 eval tasks run against the original agent on the raw Messages API. This happens locally, takes about 9 minutes and needs no deploy, so start it and keep working. The workshop tells you to expect a score of about 71%, with these results:

- F1 (daily low-stock sweep) fails on wall budget.
- F2 (promo reorder with forecast) fails with "confidence stated qualitatively".
- F3 (batch low-stock alerts) is PASS-SLOW.
- R2 usually fails.

These are the problems that the rest of the workshop addresses.

## 3. Deploy your working copy

```bash
uv run deploy starter
```

In about 20 seconds, this command uploads 5 data CSV files, the legacy tool module and 5 skills, and then creates or updates your agent and its environment on Claude Managed Agents. It finishes by printing a Console URL, where you can see the system prompt, the tool list and the attached skills.

What gets pushed is `agents/starter/agent.py`, so your edits belong there. Leave `agents/before/` alone, because it holds the original agent and is read-only.